**Can I use a plain enhanced `for` loop in Java to go through every member of our Anthropic organization, or do I have to manage pages?**

An enhanced `for` loop works once you add `.autoPager()`. The Java SDK exposes the Admin API through chained method calls, and members are listed with `client.beta().organization().users().list(params)`. Calling `.autoPager()` on the result gives you something to iterate that fetches later pages automatically:

```java
var params = UserListParams.builder().limit(10).build();
for (var user : client.beta().organization().users().list(params).autoPager()) { /* ... */ }
```

Each step of the accessor is a method with parentheses: `beta()`, `organization()`, `users()`. The Admin API handles organization management, such as members, invites and workspaces, and it ships in SDK releases from August 26, 2026 on.